**Decision guide: which recovery does your GKE cluster need?**

Self-hosted Claude Managed Agents runs agent tools in sandbox pods through the Agent Sandbox controller, whose API moves from `v1alpha1` to `v1beta1`. This guide is for a Google Kubernetes Engine (GKE) cluster that reached 1.37.2-gke.1325000 before you completed that move. One command decides the path:

```bash
kubectl api-versions | grep agents.x-k8s.io
```

**Does the output show both `v1alpha1` and `v1beta1`?** Then the stored versions, the record of which API versions a resource type has stored, need fixing. Ask one more question first: did the move's step that stores every object as `v1beta1` patch every object while the cluster ran 1.36.3-gke.1767000 or a later 1.36 version? If yes, proceed. If no, contact Google Cloud support before acting, since the fix could leave every object of a type unreadable. Don't reinstall the sandbox chart yet, because a reinstall must wait until `v1alpha1` is no longer listed.

**Does the output show only `v1beta1`?** Then decide per environment:

- An environment whose install still uses `v1alpha1` needs its sandbox chart reinstalled. An upgrade can't help here: `helm upgrade` fails with `no matches for kind "SandboxTemplate"`.
- An environment that you already switched needs only its owner references updated to `agents.x-k8s.io/v1beta1`.

**What does a reinstall cost?** Helm's history is erased, and no session gets a sandbox until the reinstall completes. Existing sandboxes, their volumes, and the network policies are kept.

**When is recovery done?** If you are partway through upgrading self-hosted Managed Agents, first finish starting the new release, including its `helm upgrade` for any sandbox chart that you didn't switch or reinstall. Then run a command in a new session and in an older one. The log from `kubectl -n cma logs deployment/cma-dispatcher` is the place to look when one fails. Remove a maintenance exclusion only when both succeed and neither version check shows `v1alpha1`.